An operations analyst at a planning firm is building an inventory of every tool a new Claude plugin exposes, and a few names do not fit her "plans" or "strategies" columns. In the Conquest MCP Server, which connects Conquest to Claude, three tools share a plan-authoring prefix: `get_plan_authoring_context`, `get_plan_authoring_current_data` and `get_plan_authoring_entity_instructions`. She can file those together under plan authoring. Two further tools stand on their own: `get_conquest_context` and `get_service_health`. All five appear among the 21 tools that the Conquest MCP Server lists in the Claude marketplace, alongside tools such as `create_plan` and `apply_strategy`, so her inventory needs a plan-authoring column plus entries for the context and service-health tools.